`LICENSE.txt` and `THIRD_PARTY_NOTICES.txt` for the self-hosted Agent Proxy sit beside the downloaded proxy once Claude Code has downloaded it for the first time. The folder is `claude-agent-proxy/versions/<version>/`, under the proxy account's `$XDG_DATA_HOME`, which defaults to `~/.local/share`:

```
~/.local/share/claude-agent-proxy/versions/<version>/LICENSE.txt
```

Claude Code also prints the license and beta notices when it downloads the proxy. They go to the log when the proxy runs as a service.